**Claude Tag Admin** is a permission on the Enterprise plan that lets a member of a Claude organization administer Claude Tag, the product that runs Claude in Slack, without holding the Owner role. It belongs to custom roles and appears under **Product controls** in the role editor at `claude.ai/admin-settings/roles`. An Owner sets it up. Any member whose custom role includes the permission is called a Claude Tag admin.